Core Maintainer approval is required for three kinds of decision in the MCP Core Primitives Working Group (WG) of the Model Context Protocol. An additive spec change needs WG consensus first and Core Maintainer approval second. A breaking or fundamental spec change follows the same path and adds wider review. Expanding the group's scope also requires Core Maintainer approval.